Only after a runner taps "View plan" does a marathon-coaching app connect to its agent's stream. By then the agent is already composing the week's schedule, and the screen stays blank until the whole reply lands at once.

The app uses event deltas in Claude Managed Agents (beta, header `managed-agents-2026-04-01`), which are text fragments that preview a reply during generation. A connection opened after a model request has started gets no deltas for that in-flight event; it sees only the buffered `agent.message` once the request completes. To see the reply appear live, the app should open the opted-in stream first and send the message afterward, as in this Python SDK code:

```python
with client.beta.sessions.events.stream(
    session.id, event_deltas=["agent.message"]
) as stream:
    client.beta.sessions.events.send(
        session.id,
        events=[{
            "type": "user.message",
            "content": [{"type": "text", "text": "Plan my training week."}],
        }],
    )
    for event in stream:
        if event.type == "event_delta":
            print(event.delta.content.text, end="")
        elif event.type == "session.status_idle":
            break
```